Students using a physics-lab notebook app may go back and fix a typo in an earlier question. The app runs on Claude Fable 5.1 and resends the full history, including thinking blocks (the model's reasoning from prior turns). The developer wants such edits to fail loudly in testing, but would prefer that production lose the stale reasoning and carry on.

Claude Fable 5.1's check is the background: the API verifies that nothing before a thinking block has changed, meaning `system`, `tools`, or an earlier message. The September 1, 2026 release notes documented `prefix_mismatch_behavior`, which chooses whether the API rejects or drops blocks that fail that check.

The setting requires the `thinking-binding-controls-2026-08-01` beta header. The developer sets it to reject in testing and to drop in production. The same header reports dropped blocks in the `input_transformations` response field.